Who can sign in, and who becomes an administrator, are two questions to settle before self-hosted Claude Managed Agents goes from 0.17.0 or earlier to 0.20.0. Google, GitHub Actions and similar issuers serve other organizations too, so restrict which callers receive a role; otherwise outsiders might get in or the server might fail to come up. Administrator rights belong with named groups, and anyone on a lower role sees only their own creations. The configuration that 0.20.0 refuses is universal `admin`, whether it comes from a group pattern like `*` or from `default_role`.